**Referring to Asana objects in API calls**

Knowing a project's name is not enough to reference it in the Asana REST API. The name first has to be looked up through a list endpoint, and the same applies to workspaces, users and tags. One shortcut exists for the authenticated user: most parameters that take a user accept the literal `me`, as in `assignee=me`. The old numeric `id` no longer exists, according to the asana-api skill in Anthropic's claude-tag-plugins repository, and what the lookup yields is the resource's string `gid`.